Writing a custom client for Claude usage and cost reports is optional. An organization that mainly needs dashboards, alerts and analytics on its Claude API consumption and spending can adopt an integration that is already built. Seven partner platforms provide one: CloudZero, Datadog, Grafana Cloud, Harness, Honeycomb, Tempo and Vantage.